# Why the MCP Inspector refuses an `http` token endpoint or a cross-origin redirect

A token endpoint served over plain `http` on a host that is not loopback will not receive certain token requests from the MCP Inspector, because the Inspector insists on `https` for them and tolerates `http` only on loopback. Those same requests do not follow a redirect that leads away from the origin of the token endpoint. Both limits cover each token request made for an MCP server that authorizes through an enterprise identity provider, the mode called enterprise-managed authorization and enabled with `oauth.enterpriseManaged`.